**Q: What's the scope of one customer-managed key on Claude Models on Google Cloud (Anthropic managed)? Whole account, or something smaller?**

The unit is the workspace. On Claude Models on Google Cloud (Anthropic managed), a customer-managed encryption key (CMEK) protects a workspace, and the same holds on Claude Platform and Claude Platform on AWS. The relationship isn't limited to one-to-one, because a single key can serve several workspaces. A staging workspace and a production workspace, for example, can share one key.

Claude Enterprise works differently: there, a key protects the whole organization, which can have only one key. Scope is also separate from coverage. Which data your key protects depends on the product, so check that for the product you actually use.